Hiro, a retired engineer who is organizing his photo archive with scripts, has just installed a plugin for guarding against mistakes and wants a first rule that he can see working.

The getting-started flow in the help for the hookify plugin (anthropics/claude-plugins-official) begins by creating a rule in plain words:

```
/hookify Warn me when I try to use rm -rf
```

Next, Hiro tries to trigger it by asking Claude to run `rm -rf /tmp/test`, and he should see the warning. To refine the rule, he edits `.claude/hookify.warn-rm.local.md`, the markdown file that holds the rule's pattern and message. From there he can create more rules as he encounters unwanted behaviors. When he wants other rules to learn from, more examples are in the `${CLAUDE_PLUGIN_ROOT}/examples/` directory.